Running a mobile app's full test suite on rented phones takes about twenty-five minutes. The developer has been slicing it into four-minute chunks so that a release agent never hits a timeout.

In a Claude Managed Agents session created with async tools, the agent can keep working while calls run, but the calls keep their time limits. `bash` gets about 5 minutes. A custom tool served by `EnvironmentWorker` or the session tool runner gets 325 seconds.

A custom tool that your own code answers, without either helper, has no time limit. Make the test suite such a tool, run it whole, and send the result when it finishes. In the Python SDK, `call` is the `agent.custom_tool_use` event and `summary` is your text:

```python
client.beta.sessions.events.send(session.id, events=[{
    "type": "user.custom_tool_result",
    "custom_tool_use_id": call.id,
    "content": [{"type": "text", "text": summary}],
    "is_error": False,
}])
```